On Tuesday, a craft brewery's developer stripped an old service account of its Google Cloud access. On Thursday, the keg-inventory agent that the account had launched was still working, and its weekly reorder summary arrived as usual.

Nothing is broken. The brewery runs Claude Managed Agents through Claude Models on Google Cloud (Anthropic managed), the Claude API run by Anthropic and reached through a Google Cloud project. Access there is checked when a session or a deployment is created, not while it runs. A running session continues after its creator loses access, and a scheduled deployment (beta) doesn't re-check its creator's access on each scheduled run.

The developer should therefore review the sessions and deployments that the old account created and stop the unwanted ones directly. The same review belongs after every user removal and every service account rotation.